What will look different on the billing side once Claude usage leaves Amazon Bedrock for Claude Platform on AWS? The invoicing party won't, because it remains AWS, and AWS commitment retirement is unchanged too. Engineers can likewise keep authenticating through AWS IAM with SigV4, although the signing context changes. The difference is the channel through which usage is billed: it stops being a native AWS service and becomes AWS Marketplace.